Late on a Friday, a junior developer named Kwame is preparing to commit and would like something to stop him if his change introduces a serious flaw. The Opsera DevSecOps plugin, listed in the Claude plugin marketplace, includes a pre-commit security gate that does this. The gate runs automatically before git commits, so Kwame does not have to remember a command. It scans staged changes, the edits he has marked for inclusion in the next commit. If it finds issues of critical or high severity, it blocks the commit. The plugin's listing gives the purpose as catching issues early, and here that means a critical or high-severity flaw is stopped before the commit is made.